**Q: My `anthropic_beta_workspace` data source isn't picking up `inference_data_privacy` at all. What does that attribute describe, and what am I missing?**

Check your `betas` list. The Anthropic Terraform provider reads `inference_data_privacy` only if you put `efs-2026-10-01` in `betas`, the list of values sent in the `anthropic-beta` header. The attribute describes where the Workspace's retained inference data and transcript copies go, and whether Anthropic's human review applies to the Workspace. On the data source it is read-only and made up of nested attributes. Adding the beta value looks like this:

```hcl
data "anthropic_beta_workspace" "example" {
  workspace_id = var.workspace_id
  betas        = ["efs-2026-10-01"]
}
```